Permission prompts and questions in Claude Code changed in version 2.1.339 so that they wait while the user has an unsent message. To answer one, the user first has to deal with that message in one of three ways: send it, clear it, or stash it. The keyboard shortcut for stashing is Ctrl+S.